**Q: What did Claude Cowork actually do overnight in Travis Bryant's territory scoring run?**

According to Bryant, Anthropic's Head of US Mid-Market GTM (go-to-market), he pointed Claude Cowork at his 4,000-account list once the scoring rubric was set. It ran overnight and scored each account one by one. For evidence it used deep web research, Salesforce data and BigQuery data. The output included a numerical score and a written rationale for every dimension of the rubric. The purpose of the scores was to help each assigned account executive prioritize the accounts in their territory.